A developer at a ski resort is choosing timeouts for a retry loop. The loop asks Anthropic to remove its record of an Amazon S3 bucket left over from a lift-staffing assistant, and the current limit is five minutes.

Five minutes is too short. With customer-owned storage for Enterprise Frontier Safeguards (EFS, a Claude Platform beta), deleting a `draining` bucket's External Storage through the Admin API takes repeated calls once `status.removal_started` is `true`. The delete is sent again every few minutes, and success can take about 30 minutes. A refusal that persists after an hour is the point to stop and contact the Anthropic account team.

The loop also handles 503 separately. That error on the External Storage delete means nothing changed, so the right response is to try again later.